**Letting gateways and proxies share an MCP discovery response**

A shared gateway or caching proxy in front of a Model Context Protocol (MCP) server MAY store a `server/discover` answer and hand it out across different authorization contexts when the server has marked it as free of user-specific data. Clients have the same permission. In protocol version 2026-07-28, the server makes that declaration in its `DiscoverResult` by setting the `cacheScope` field to `"public"`.